**How tool calls and events travel with a hosted streaming MCP server**

With one kind of hosted Model Context Protocol (MCP) server, Claude Code makes tool calls as HTTP POST requests while the server streams events back as server-sent events. Before that, an HTTP connection to the configured URL is opened and the MCP protocol is negotiated in a handshake. On disconnect, reconnection happens automatically. These five stages (initialization, handshake, streaming, requests and reconnection) form the SSE connection lifecycle set out in the plugin-dev plugin's mcp-integration reference.